Rosa maintains a billing service and asks Claude Code a dozen small questions a day. She is tired of scrolling past an introduction and a running commentary to find the answer, so she has been typing "just give me the result" at the end of each prompt. She still wants the work done carefully.

Claude Code has a built-in option for this. Version 2.1.237, released on August 20, 2026, added an output style called "Concise". With it, Claude leads with results and skips preamble and narration, while doing the work just as thoroughly. Only the way the reply reads gets shorter.

To turn it on, Rosa runs `/config` and selects "Concise" under Output style. If she is unsure whether her installation is recent enough, `claude --version` shows the installed version.